`server_tool_use` blocks usually show a server tool that has already run, but the Claude API has an exception for mixed calls. If Claude calls a server tool and a client tool in the same group of parallel tool calls, control returns to the application before the server tool runs. The response has `stop_reason: "tool_use"`, and the `server_tool_use` block has no result block yet. After the application returns the client tool results, the API runs the pending server tool.